**I lowered a workspace's rate limit with the Claude API five minutes ago and got a 200 back, but traffic doesn't seem any more restricted. Did it fail?**

Probably not; it may simply be too early. Changes made with Set Workspace Rate Limits (`POST /v1/organizations/workspaces/{workspace_id}/rate_limits/{rate_limit_id}`, in the beta organization API) take effect within about an hour. The response shows the rate-limit group's entry with your request applied, but enforcement can lag behind it.

The same window covers both kinds of change: setting an override with an integer `value` and clearing one with `null`. Allow roughly an hour before you judge whether the new limit is working.